At a meetup, Chloe jotted down the plugin name `feature-dev` but not where it comes from. Back at her desk she wants to try it in Claude Code without hunting for its catalog first.

She can give the name alone. In a Claude Code session she runs:

```
/plugin install feature-dev
```

With the form `/plugin install <name>`, Claude Code looks the name up in her marketplaces, the plugin catalogs she has available. If one of them contains the plugin, its details open in the `/plugin` panel. If none does, she sees `Plugin "<name>" not found in any marketplace`, with the name she typed filled in. Because the lookup covers only her own marketplaces, a plugin kept in one she hasn't added produces that message too.